**Beginner question: when my Claude agent is on step 30, what actually gets sent to the API?**

By default, everything so far: the system prompt, the tool definitions and every earlier turn. The next step sends it all again, plus what was added. In a task of 40 turns, the first turn goes out 40 times, which is why the cost of an agentic task grows with roughly the square of its turn count rather than in a straight line.

Prompt caching is the remedy to apply first. The conversation is still resent on each turn, but each resend costs a tenth as much or less and processes faster. The exact cache-read price depends on the model.